**My Claude Code plugin needs some npm packages. I figured a Setup hook running `npm install` would cover every user. Right?**

Not by itself. The `Setup` event doesn't fire on every launch, only with `--init-only`, or with `--init` or `--maintenance` plus `-p`, so a plugin can't rely on it alone. The practical pattern is to check for the dependency on first use and install it if it's missing. For example, a hook or skill can test for `${CLAUDE_PLUGIN_DATA}/node_modules` and run `npm install` if that directory is absent.

You may not need this pattern if you distribute the plugin through a marketplace. In that case Claude Code installs eligible Node.js package dependencies automatically when it caches the plugin.